**Comparison: The Roles of Claude, Amira and Teachers in Amira's Reading Tutoring**

Anthropic's customer case study on Amira Learning describes three participants in comprehension tutoring: Claude, the Amira tutoring product, and educators. Their roles differ.

| Participant | Role described |
|---|---|
| Claude | Analyzes texts to match comprehension skills with passages, and is used offline to pre-generate and review responses |
| Amira | Chooses a reply after each student turn from a curated set of dozens of possible responses |
| Teachers | Are to be assisted by AI, with their needs driving its use cases |

**Claude prepares material.** Content analysis is one of its jobs. To exercise the skill of explaining how setting influences plot, for instance, Claude might choose a story with a vivid and rich setting.

**Amira conducts the conversation.** Ran Liu, Amira's Chief AI Scientist, calls the arrangement a closed-loop system, in which replies come from a prepared set. Liu said the design "enables dynamic and engaging interactions while maintaining strict control over educational quality and safety."

**Teachers are supported, not replaced.** Liu envisions AI supporting educators rather than replacing human teaching. Liu argued for working closely with teachers, administrators and literacy coaches, described as the people closest to the students, and said, "AI should assist teachers, and teachers' needs should drive the use cases of AI."

**How teachers see Amira's part.** Liu reported that teachers are amazed that Amira understands their students and responds appropriately. According to Liu, this makes students feel heard and provides excellent modeling of responses.